**First time restoring someone's pre-update Claude for M365 history on Windows. Is running the export script enough of a backup?**

Not by itself. Start by closing every Office app, including Outlook. Run the Claude for M365 data export script with an output folder outside the Office folder, and pick a new folder each time, because the script replaces an earlier export.

The script copies only older-format stores (folder pairs ending in `.indexeddb.leveldb` and `.indexeddb.blob`) and can skip one it doesn't recognize. So before opening any Office app, also copy every folder under `%LOCALAPPDATA%\Microsoft\Office\16.0\Wef\webview2` whose name starts with `https_pivot.claude.ai_0`, contents included, into the output folder. Use one new subfolder per `IndexedDB` folder, and note the path each came from. Treat the output folder as a secret.